**One key or two for a pilot across linked organizations**

An enterprise with linked organizations may have an admin key from one organization while the plugin lives in another. That key cannot be used to change the plugin's installation settings through the Claude Enterprise Plugins API. Either create a key in the plugin's organization that carries both needed scopes, or keep the existing key for the group lookup (`read:rbac_groups`) and create another in the plugin's organization for the setting changes. The limit comes from `write:plugins`, which acts only where its key was created.